**What goes in `data/tls.ext`? The signing command for my MCP tunnel cert references it and I have no such file.**

You write it before signing. It holds the server certificate's extensions for the manual install of MCP tunnels on Claude Platform (research preview):

```bash
cat > data/tls.ext <<EOF
subjectAltName = DNS:${TUNNEL_DOMAIN},DNS:*.${TUNNEL_DOMAIN}
authorityKeyIdentifier = keyid,issuer
extendedKeyUsage = serverAuth
EOF
```

The first line satisfies a firm requirement: the certificate's Subject Alternative Name (SAN) must include the wildcard `*.<tunnel-domain>`. `TUNNEL_DOMAIN` is the domain you copied from the Claude Console.

`openssl x509 -req` applies the file through `-extfile data/tls.ext`. That option works on OpenSSL 1.1.x, while the alternative `-copy_extensions` exists only in OpenSSL 3.0 and later.